Technicians use an appliance-repair assistant on the Claude API. In each test it must find the right service-manual page, work out the failed part and return the answer in a fixed layout. Configuration B scores ten points below configuration A, and the results show only rows of zeros with no clue to the cause.

A case that needs retrieval, reasoning and formatting together scores 0 whenever any one of them breaks. For a headline number that design is fine. It falls short when the goal is to learn why variants differ.

For diagnosis, each eval case should test one capability. The team can write retrieval cases that check only the page found, reasoning cases that supply the page and check the part, and formatting cases that check only the layout. B's weak step then shows up directly.